**I'm opening my first online shop and keep seeing "Sidekick" mentioned around Shopify. What is it, and what would it do for someone like me?**

Sidekick is Shopify's AI assistant, powered by Claude, and it provides conversational commerce guidance to merchants. Anthropic's "The Enterprise AI Transformation Guide for Retail" lists three kinds of help it gives. For new merchants, it acts as a guide through setup. It also helps optimize listings, and it surfaces growth opportunities from business data. Merchants ask their questions in natural language, and Claude translates complex requests into actionable insights. The guide presents Shopify's Claude deployment as democratizing expert guidance that was previously available only to enterprises with dedicated teams.